A junior engineer named Aisha has been asked to make her company's Windows training app notice when a presenter begins or ends showing their screen. She needs to know what information arrives with that event and what to do first.

In the Zoom Video SDK the event is the `onUserShareStatusChanged` callback. It receives three parameters: a share helper, a user, and a share action, the object that represents the specific share stream. The example in the Zoom plugin of Anthropic's knowledge-work-plugins repository returns early when the share action is null, then reads the current state:

```cpp
void onUserShareStatusChanged(IZoomVideoSDKShareHelper* pShareHelper,
                               IZoomVideoSDKUser* pUser,
                               IZoomVideoSDKShareAction* pShareAction) {
    if (!pShareAction) return;
    
    ZoomVideoSDKShareStatus status = pShareAction->getShareStatus();
    // ...
}
```

The example then branches on `status`, subscribing on start or resume and unsubscribing on stop.